**Enumerating the targets on a Claude Tag bundle**

If you have a Claude Tag bundle's ID and need to see its targets, the endpoint is GET /v1/organizations/claude_tag/bundles/{bundle_id}/targets. In the Anthropic TypeScript SDK the outcome of that request has the type `BetaClaudeTagBundleTargetsPageCursor`. The first argument is the bundle's ID, not a target's, and the beta method to call is `list` on `bundles.targets`:

```ts
client.beta.organization.claudeTag.bundles.targets.list(bundleID, { ...params })
```